# Questions and answers: when a Claude Skill is the better choice

The answers below draw on Anthropic's guide "Skills explained," dated March 5, 2026.

**What is a Skill?**
It is a folder holding instructions, scripts and resources. Claude discovers it and loads it dynamically when it is relevant to a task. Anthropic suggests thinking of Skills as "specialized training manuals" that lend Claude expertise in specific domains, from Excel spreadsheets to an organization's brand guidelines.

**What does one look like in practice?**
Anthropic's example is a brand guidelines Skill that records a company's color palette, typography rules and layout specifications. Claude applies these automatically when producing presentations or documents, so the user does not restate them.

**When is an ordinary prompt enough?**
The guide keeps prompts, the instructions typed during a conversation, for four kinds of need. "Summarize this article" is a one-off request, and "Make that tone more professional" is conversational refinement. "Analyze this data and identify trends" concerns immediate context, while "Format this as a bulleted list" is an ad-hoc instruction.

**When should a prompt become a Skill?**
The trigger is typing the same prompt repeatedly across multiple conversations. An instruction such as "format this analysis with executive summary, key findings, and recommendations" qualifies. Converting it removes the need to re-explain the procedure and, Anthropic says, makes execution consistent.

**How is a Skill different from a Project?**
A Project, which is a self-contained Claude workspace with its own knowledge base, provides persistent context for one body of work: a codebase, a research initiative or a client engagement. A Skill teaches Claude how to do something. Anthropic treats copying identical instructions across multiple Projects as the signal to create a Skill.